**Architecture decision record: a per-session proxy in front of the Claude API**

**Context.** We self-host sandboxes for Claude Managed Agents (beta) with the `cma-sandboxes` Helm chart, one pod per session. An agent that is prompt-injected, meaning steered by instructions planted in content that it reads, can send what it has read to any address within its sandbox's reach. Our cluster is GKE with Dataplane V2, the only kind on which the chart offers a host allowlist, so we set `egress.mode` to `fqdnGke`. The list in `egress.fqdnGke.hosts` holds the hosts that our agents' commands use and `api.anthropic.com`.

**Problem.** That last entry is an exit. Code in the sandbox can call the Claude API with a Developer API key of its own and then use a feature that contacts other servers, for example the MCP connector. The chart decides which hosts are reachable and has no say over what is sent to them.

**Decision.** We adopt two measures, and both are needed:

1. A proxy outside each sandbox forwards only that session's calls to the API.
2. Every other route to the API is blocked.

**Consequences.**

- With sandboxes calling the API through a proxy, `api.anthropic.com` no longer has to stay in `egress.fqdnGke.hosts`.
- Our model for the design is the NVIDIA OpenShell sandbox example, at `managed-agents/self-hosted-sandboxes/openshell` in the `anthropics/claude-quickstarts` repository. It uses a spawn script, where the `ant` CLI calls a script to launch each sandbox, and we run the chart.

**Remaining risk.** Under `fqdnGke`, a sandbox can still carry data out inside DNS lookups. This decision addresses the API route only.